Anthropic-schema tools on the Claude API (`memory`, `bash`, `text_editor`, `computer` and `browser`) have schemas that are trained-in. Claude has been optimized on thousands of successful trajectories that use these exact tool signatures. As a result, it calls them more reliably and recovers from errors more gracefully than it would with a custom tool that does the same thing. That is the reason to use one instead of defining an equivalent.